To give Claude an accurate list of Zoom Clips endpoints, the partner-built Zoom plugin keeps an inventory whose methods and paths are generated from the `paths` object of Zoom's official API Hub OpenAPI document for Clips. The inventory mirrors that OpenAPI document. It lives in the plugin's rest-api skill, inside the anthropics/knowledge-work-plugins repository on GitHub, under the file name `clips.md` in the skill's `references` folder.